Restoring an encrypted database backup of self-hosted Claude Managed Agents, as a rollback after an upgrade might require, depends on one file. If that file is gone, the backup can't be restored. It is the private `age` key, `cma-backup.agekey`, and it belongs in a location separate from the backups themselves. Making a backup calls for a different file: the command encrypts the dump with the public key, which it reads through `$(cat cma-backup.agepub)`. Keep `cma-backup.agepub` in the directory where you run that command.